The reach of the `resumption-2026-10-08` header extends past a single request. It is the beta header of Resumable Messages on the Claude API, the feature under which another model might take over a turn that Claude refused. Having the header on the refused request isn't enough. After the fallback, when the `assistant` message contains a `fallback` block, each later request carries the same header, along with every complete block exactly as it was received.